**Q: After years as product counsel, I distrust "it's just an internal tool" and "we already do something similar". Does the `is-this-a-problem` skill catch lines like those?**

It lists both as traps, along with adding a vendor to an integration. The skill belongs to the product-legal plugin in Anthropic's anthropics/claude-for-legal repository. For an internal tool, it notes that such tools still process personal data and asks: "Whose data does it touch? Employees, customers, third parties?" For the claim of similarity, its view is that the difference is usually where the issue lies, so the catch question is: "Similar how? What's actually different?" A new vendor may touch a new data category, which potentially implicates privacy and vendor-risk regimes, and the skill has Claude ask: "What data flows to them?"